**Previewing a Slack change before Claude picks it up**

An administrator at a Claude Enterprise organization may want to read what will change before new instructions reach Claude in a Slack channel. If the rest of the organization's configuration already lives in Terraform, the plan gives that review step, and Terraform is the fitting way to manage Claude Tag. The answer differs for an administrator who operates a custom pipeline. That person should skip Terraform and call the beta Claude Tag API to sync the settings from version control.